# Design note: failures that Claude Code declines to retry

Several failures in Claude Code are reported or absorbed without re-sending the request.

*Duplicate tool calls.* Suppose a server error, dropped connection or stalled stream hits an unfinished response after Claude has completed a block of text or a tool call, or has begun one after finishing its thinking. A re-run could execute the same tool calls twice. Claude Code instead preserves what was completed, runs any tool calls that Claude finished, and picks up the turn from their results. Versions before v2.1.199 threw away the partial output on a mid-stream server error and reported the entire turn as failed.

*A setup the user has to fix.* Most TLS certificate validation failures surface on the first attempt so that the certificate setup can be corrected at once. Typical causes are an expired certificate, a missing `NODE_EXTRA_CA_CERTS` bundle and a TLS-inspecting proxy. Transient conditions such as a handshake timeout remain eligible for retry. Before v2.1.199, certificate failures used the full retry budget.

*An intermediary that repeats itself.* From v2.1.208, an Amazon Bedrock streaming response with an unexpected content-type isn't retried, since the gateway or proxy that rewrote it would rewrite the retry identically.

*An empty success.* When a failed streaming request is retried without streaming and returns a success status but no Claude API message in the body, the turn ends with that error.

*A denial of the content.* Administrators can set up a policy check with Inference hooks, a Claude Enterprise feature. A denial appears as an `API Error:` line with the denial message, ending in their configured instructions or, by default, advice to contact them. It concerns the request's content, so neither the same model nor a fallback model receives the request again. Before v2.1.239, a re-send without streaming or on a configured fallback model was possible.